A merchant on Grab whose competitors are boosting sales through promos can get advice on running effective promotional campaigns. The same merchant can receive suggestions for new menu items, drawn from local trends and competitor analysis, and help analyzing performance data to find growth opportunities. According to Anthropic's case study, all three services come from the Merchant AI Assistant, which Grab powers with Claude.